**The long-request `ValueError` and its two off switches (Anthropic Python SDK)**

A `ValueError` from the Anthropic Python SDK can signal that a non-streaming request is expected to take longer than approximately 10 minutes. Two changes disable it. One is passing `stream=True`. The other is overriding the `timeout` option, at the client level or at the request level.

```python
from anthropic import Anthropic

# Overriding timeout on the client disables the error
client = Anthropic(timeout=1200.0)
```

With the error disabled, a non-streaming request whose latency exceeds the timeout still has its connection ended and is retried without a response.